A computer science student, Amara, has started hunting for software flaws on weekends. She would like to look at some of Anthropic's public code, and before spending any time on it she wants to read the rules that the company sets for people who find and report bugs.

She opens SECURITY.md, the security policy of the GitHub repository anthropics/claude-code-playground. The file does not spell out those rules itself. It says that Anthropic's Bug Bounty Program guidelines are on its HackerOne program page:

https://hackerone.com/anthropic

HackerOne is where Anthropic's security program is managed, according to the same policy. The program page holds the guidelines, and the policy gives a separate link, to a HackerOne submission form, for reporting a validated vulnerability. Amara goes to the program page to read the guidelines first.